Projects kept in a version control system other than git can still have the edits of Claude Code background sessions separated from one another, just as git repositories do through worktrees. The way to get this is to configure a `WorktreeCreate` hook. The protection depends on the hook succeeding: should it fail in a non-git directory, Claude drops isolation for that directory and makes its changes directly in the working directory.